A database developer at an engineering consultancy is designing a table for cloud Cowork sessions. Her draft has one mandatory "owner" column and a mandatory project column, and the first import breaks on empty values.

The response of the Compliance API's `GET /v1/compliance/apps/sessions/remote` explains why. Each remote session (a Cowork session in an Anthropic-managed cloud environment) in the `data` array includes:

- `id`: the remote session identifier
- `created_at`: the creation time, RFC 3339 in UTC
- `organization_uuid`: the UUID of the organization it belongs to
- `claude_project_id`: the bound project's ID, or null with no project binding
- `agent_id`: the automated agent that owns the session, or null for user-owned sessions

At most one of `user` and `agent_id` is set on a session. Separate nullable columns for user, agent and project match that shape.